Deleting Zoom call records uses two APIs, Delete a user's call log and Delete a user's call history. In the Zoom plugin's reference of classic OAuth scopes, part of anthropics/knowledge-work-plugins, these two make up the full API list of both write scopes in the call log family. The difference is whose data is covered: the user's own call log information falls under `phone_call_log:write`, and all users' call log information under `phone_call_log:write:admin`.